**`ANTHROPIC_MODEL` and `CLAUDE_CODE_AUTO_CONNECT_IDE` versus their settings keys**

`ANTHROPIC_MODEL` and `CLAUDE_CODE_AUTO_CONNECT_IDE` are Claude Code environment variables that each have a matching settings key, `model` and `autoConnectIde`. For these two pairs Claude Code looks at the variable first and falls back to the setting only if the variable is unset. The order is not a general rule. Other behaviors that have both a variable and a dedicated key can be read in a different order, so check the specific pair you are configuring.